**When a custom tool server reaches dozens of tools (Claude Agent SDK)**

A server of custom tools, meaning your own functions exposed to Claude through the Claude Agent SDK's in-process MCP server, can start with one or two tools and keep growing. Once the count climbs into the dozens, the way to scale is to hold tools back and load each one only when Claude has a need for it. The Agent SDK feature that does this deferred loading is called tool search. Since it is enabled by default, a `ToolSearch` call can show up among the tool calls in a response while Claude fetches the schema of a deferred tool.